Omar runs a service that executes customers' scripts, and he wants to drop one header from outgoing requests, add another, watch the responses and choose the status code of a rejection. Anthropic's Sandbox Runtime (srt) supports this through `network.filterRequest`, a callback set by library consumers that decides on each request.

An allow decision may carry header edits, `removeHeaders` and `setHeaders`, and an `onResponse` observer. A deny decision may choose its status; if it does not, the status is 403.

Timing matters for the request-rewriting options that accompany the callback, such as `stripResponseHeaders` and `requireHostMatch`. srt reads them when the proxy starts, and `updateConfig` does not change them. Omar must settle these options before the proxy starts, since adjusting them later through `updateConfig` has no effect.